**Q: My citations came back with page numbers for one document and character positions for another. Is that a bug?**

That is expected. In a Claude Messages API response, a `text` block has a `text` string and a `citations` field, which is an array of citations supporting that text, or null. The type of each citation depends on the kind of document being cited:

- A PDF gives `page_location`.
- Plain text gives `char_location`.
- A content document gives `content_block_location`.

The page numbers therefore came from a PDF and the character positions from a plain text document. Have your code check each citation's `type` before reading its location fields, and handle a null `citations` value.